**We run Claude Platform on AWS. Can I pause a Managed Agents deployment with the same api.anthropic.com URL and bearer key, or does it look different for us?**

The request looks different. On Claude Platform on AWS, the pause call for a Managed Agents (beta) deployment goes to a regional `aws-external-anthropic` host and is signed with AWS Signature Version 4 (SigV4) using your AWS credentials:

```bash
curl https://aws-external-anthropic.$AWS_REGION.api.aws/v1/deployments/$DEPLOYMENT_ID/pause \
    -X POST \
    -H 'anthropic-version: 2026-10-21' \
    -H 'anthropic-beta: managed-agents-2026-04-01' \
    --aws-sigv4 "aws:amz:$AWS_REGION:aws-external-anthropic" \
    --user "$AWS_ACCESS_KEY_ID:$AWS_SECRET_ACCESS_KEY" \
    -H "x-amz-security-token: $AWS_SESSION_TOKEN" \
    -H "anthropic-workspace-id: $ANTHROPIC_AWS_WORKSPACE_ID"
```

The region appears twice, in the hostname and in the `--aws-sigv4` string. The access key and secret go in `--user`, the session token goes in `x-amz-security-token`, and the workspace is named by the `anthropic-workspace-id` header.